**Why earlier transcripts are not overwritten**

By round 3 of a `/claude-api hillclimb` loop, the analyzer that proposes changes to a Claude-powered app may need to know how one eval case behaved originally versus after two edits. Answering that means diffing `baseline/traces/case_17_rep0.json` against `v2/traces/case_17_rep0.json`. Both files exist only because transcripts are stored separately for every round, with each repetition in its own file, inside that round's `traces/` directory.